A successful request doesn't prove that a Claude Managed Agents session will work when Anthropic Human Review, Anthropic's review of automated safety findings, is off. Among workspaces that can't run sessions, some accept the request, and the failure surfaces only once the session runs. The remedy is to use a workspace where Anthropic Human Review is on. More commonly the problem shows up right away, when the session is created or sent a message, as a 400 error carrying the code `workspace_human_review_disabled`.